`"previous_message_id": null` is what the first turn of a conversation sends inside the `diagnostics` object when it uses cache diagnostics on the Claude API:

```json
"diagnostics": {"previous_message_id": null}
```

Include `diagnostics` on every later turn too. Since September 9, 2026, the API has stored a request's fingerprint only when that object is present. A request with nothing but the `cache-diagnosis-2026-04-07` beta header was still accepted, but no fingerprint was stored, so a later turn pointing `previous_message_id` at it reports `previous_message_not_found`.